**Lowered `max_tokens` to keep replies short, and now thinking errors out**

*I want brief answers from Claude Opus 4.6, so I cut `max_tokens` to 1000 and left extended thinking at a 10000-token budget. The Claude API refuses the call. Why would a smaller limit be invalid?*

Your thinking budget is now larger than the output limit. With extended thinking on Claude Opus 4.6 and earlier models, `budget_tokens` (the allowance for thinking) must be less than `max_tokens` (the output limit):

```
# Wrong: budget_tokens must be < max_tokens
thinking: budget_tokens=10000, max_tokens=1000  -> Error!

# Correct
thinking: budget_tokens=10000, max_tokens=16000
```

To keep a budget of 10000, raise `max_tokens` above it; 16000 works. Equal values break the rule too, because the budget has to be strictly smaller.